**Five retired 34.162 addresses**

The following single-host entries are Anthropic's phased-out outbound addresses:

```text
34.162.46.92/32
34.162.102.82/32
34.162.136.91/32
34.162.142.92/32
34.162.183.95/32
```

Outbound here means addresses Anthropic connects from to reach customer systems. Anthropic no longer uses these five, so any firewall rule or IP allowlist that still contains them should have them deleted. The outbound IPv4 ranges Anthropic currently lists are `160.79.104.0/21` and `153.61.208.0/20`.